**One Claude Tag credential created and another deleted after a sign-in**

A creation paired with a deletion in the Activity Feed doesn't have to mean that someone added one Claude Tag credential and removed an unrelated one. A sign-in that replaces a secret leaves this trace when the credential is an `mcp_oauth` credential. Code that follows secret replacements should account for the pattern alongside the update and rotation events that other replacements produce. Claude Enterprise organizations are the only ones with the beta Claude Tag API.